Creating and updating contacts in Apollo from Claude corresponds to `apollo_create_contacts` and `apollo_update_contacts`. Moving contacts into or out of an email sequence corresponds to `apollo_add_contacts_to_sequence` and `apollo_remove_contacts_from_sequence`, and contacts are added to existing sequences with the user's confirmation. Email accounts are covered by `apollo_list_email_accounts`. The Claude marketplace shows all five tools under the Apollo.io connector.